Not every deployment can be handed a setup token, and not every one can be allowed access to `api.anthropic.com`. A Claude Enterprise MCP tunnel can be installed under either limit. You create the certificate authority (CA), and someone with the Owner or Primary Owner role adds it in claude.ai, which removes the tunnel stack's need for both things. The approach is called using your own certificates. It is not free of tokens altogether, since the stack must still have a connect token.